**Q: We ship a library that parses support tickets into JSON through a forced tool call. What should its Claude Fable 5.2 code path be, given that we don't control our users' org settings?**

Plan two branches, since forced tool use returns a 400 `invalid_request_error` on Claude Fable 5.2. The main branch uses structured outputs: either strict tool use (`strict: true` with `tool_choice: {"type": "auto"}`) or JSON outputs. Both give schema-valid JSON.

The second branch is for organizations with customer-managed encryption keys. Structured outputs aren't available there for Claude Fable 5.2 or Claude Mythos 5.2, which rules out strict tool use and JSON outputs alike. That branch leaves out `strict` and validates the tool input in your own code.